**First time looking at HIPAA readiness for Claude on Google Cloud. How wide is its reach, and where are the details written down?**

On Claude Models on Google Cloud (Anthropic managed), HIPAA readiness applies to your entire Anthropic organization. It is also permanent: after it is enabled, no administrator can disable it. Do your reading before you enable it.

Start with the feature eligibility table and Anthropic's description of what HIPAA readiness does not cover. Then read the HIPAA Implementation Guide, found at `trust.anthropic.com/resources`. The guide lays out the requirements, the covered features, and the points to confirm with your Anthropic account representative.